The Getting Help list in the Claude Cookbooks issue guidelines has three entries. Documentation is at docs.claude.com, the Discord community is at anthropic.com/discord, and API status is reported at status.anthropic.com. The list sits near the end of `.github/ISSUE_GUIDELINES.md` in the anthropics/claude-cookbooks repository on GitHub, just before the code of conduct.